**The hardest bug reported in zoom-meeting-sdk-windows**

The zoom-meeting-sdk-windows skill records its authors' debugging experience with the Zoom Windows Meeting SDK. Of the missing Windows message loop, which leaves SDK callbacks not firing, they wrote: "This was the hardest bug to find during development". Finding it took them about 2 hours. The skill is part of the partner-built Zoom plugin in Anthropic's knowledge-work-plugins repository, and it documents the problem in `troubleshooting/windows-message-loop.md`.